**Our sync script keeps finding channels in the Claude Tag API's channel list that it never created. Read-only mode is on, so where are they coming from?**

Read-only mode refuses setting a channel up in claude.ai's administrative settings, but three allowed actions can still set one up as a side effect:

* Using Claude in the channel for the first time
* Saving an allowed setting on the channel
* Adding Claude to the channel in Slack, unless Claude is off there

A channel set up in any of these ways appears in the API's list of channels. A script built on the Claude Tag API (beta, Claude Enterprise organizations only) should expect entries that it didn't create, even while the mode is on.